investment-proposal, a component of the Meeting Prep Agent plugin in the Claude marketplace, creates professional investment proposals for prospective clients. The plugin's listing names four subjects that a proposal covers: the firm's approach, the proposed allocation, the expected outcomes and the fee structure. Pitching new clients is a situation in which the listing says to use it.